`spinnerTipsOverride` lets you supply your own tips for the spinner line that Claude Code shows while Claude works. Your tips join the same rotation as the built-in ones, or they can replace them. The value is an object with four optional fields: `tips`, `tipsFile`, `label` and `excludeDefault`. The setting is unset by default, so only built-in tips appear. `tipsFile`, `label` and tip objects need Claude Code v2.1.247 or later, and nothing shows if `spinnerTipsEnabled` is `false`.

```json
{
  "spinnerTipsOverride": {
    "tips": ["Run /review before opening a PR"]
  }
}
```